The deployment target for a catering company's menu-costing agent has just changed from Microsoft Foundry (hosted on Anthropic) to Microsoft Foundry (hosted on Azure). The agent runs on Claude Opus 4.7. It fetches ingredient prices and reconsiders its substitutions after each fetch, and the team wants to keep that behavior.

What they depend on is interleaved thinking: reasoning that occurs between tool calls. Claude Opus coverage through the Messages API varies by platform.

| Platform | Claude Opus models with Available status |
| --- | --- |
| Claude Models on Google Cloud (Google managed) | 5.6, 5.5, 5, 4.8, 4.7, 4.6 |
| Microsoft Foundry (hosted on Anthropic) | 5.6, 5.5, 5, 4.8, 4.7, 4.6 |
| Microsoft Foundry (hosted on Azure) | 5.5, 5, 4.8 |

Claude Opus 4.7 is missing from the Azure-hosted row, so the team should pick Claude Opus 5.5, Claude Opus 5 or Claude Opus 4.8 there.